**When a Security posture `comment` is null, how do I tell "no comment exists" from "I couldn't see it"?**

Read `comments_status` in the Compliance API response:

- `available`: comments were read; `null` means none, or saved moments ago.
- `not_enabled`: the endpoint doesn't return comments for the organization.
- `not_permitted`: the key lacks both `read:compliance_user_data` and `read:org_audit`; every `comment` and `attested_by` is `null`.
- `requires_organization_key`: the key wasn't created in the organization, as with a parent-organization key. Retrying won't help.
- `unavailable`: comments couldn't be read. A later request might succeed, though some causes last until the customer acts.

Values can be added; treat an unknown one as `unavailable`. The schema defines all five, but the endpoint returns no comments and sends only `not_enabled` or `not_permitted`.